**Q: Besides downloading, what can I do from Python with files that Claude's Skills generate?**

You can also inspect, list and delete them. The Claude Skills Cookbook shows four Files API methods, all on `client.files`: `download` returns the binary content, `retrieve_metadata` returns details such as the filename and size, `list` returns all files, and `delete` removes one. Three of them take a `file_id`; `list` is called with no arguments, and you iterate over `files.data`, where each entry has `filename` and `created_at`.

```python
content = client.files.download(file_id="file_abc123...")

info = client.files.retrieve_metadata(file_id="file_abc123...")
print(f"Filename: {info.filename}, Size: {info.size_bytes} bytes")

files = client.files.list()
for file in files.data:
    print(f"{file.filename} - {file.created_at}")

client.files.delete(file_id="file_abc123...")
```